# Handoff memo: first install of self-hosted Claude Managed Agents on a `generic` cluster with `runc`

You are taking over a new Kubernetes install. Our nodes can run neither gVisor nor Kata, the sandboxed runtimes that Anthropic recommends, so sandboxes will use `runc`, the standard container runtime. Agents' commands will share each node's kernel, and a kernel flaw can give an agent control of the node and all its pods.

Start with access. If our Claude Console organization has it, sign in and switch to that organization. Otherwise, ask the Anthropic account team.

Our cluster qualifies because it is outside Google Kubernetes Engine (GKE), though it still has to meet the requirements for other clusters, apart from the sandboxed runtime. The sandbox values file, `cma-values.yaml`, has `platform` set to `generic`; `eks` and `aks` are the only other values that work with `runc`.

Follow the stack install until that file is saved, and do not run the last `helm install` yet. Reserve the sandbox nodes with their label and taint. Then write `runc.yaml`, a `RuntimeClass` on `apiVersion: node.k8s.io/v1` whose `metadata.name` and `handler` are both `runc`, with its `scheduling` block included, and create it using `kubectl apply -f runc.yaml`.

Name the class in `cma-values.yaml`:

```yaml
runtimeClass:
  name: runc
  create: false
```

On Amazon EKS, `create: false` is what prevents the chart from making its own class. Finally, from the top directory of the archive for the server's release, run:

```bash
helm install cma kubernetes/chart --namespace cma -f cma-values.yaml --wait
```